A logistics company runs an internal tool that summarizes freight contracts for its own staff. Its Claude organization already has Legacy zero data retention (Legacy ZDR), and the developer wants to move the tool to a model that requires data retention. Anthropic calls such models Covered Models.

The data retention exemption fits this case. With it, an organization that already has Legacy ZDR can use supported Covered Models under Legacy ZDR. On Claude Platform, the company gets it through the application for Enterprise Frontier Safeguards (EFS, in beta), submitted in the Verification Portal, Anthropic's site for applying to programs.

The exemption depends on Legacy ZDR being in place, and it does not turn Legacy ZDR on. A team whose organization lacks Legacy ZDR would not gain it by receiving approval for this application.